Ingrid maintains a build system written in Go. She wants it to hand tasks to the agent behind Claude Code, but when she looks at the Claude Agent SDK she finds that it is programmable only in Python and TypeScript. Rewriting the build system is out of the question.

She can still drive the same agent loop from Go. For any language other than Python or TypeScript, the route is to run the Claude Code CLI as a subprocess, which means a child process that her own program starts. Her Go code launches the CLI and passes two options:

- the `-p` flag
- `--output-format json`

The approach is not tied to Go. A teammate working in Ruby or Java would start the Claude Code CLI as a subprocess with `-p` and `--output-format json` in the same way.